**I've built agents for a while, but I'd like to compare compaction against clearing with data instead of gut feel. What's worth recording per run?**

The Claude Cookbook context engineering example (March 20, 2026) offers a template in its Python `SessionResult` container. For each session it records `token_trajectory`, a list of (turn, total context tokens) pairs, and `events`, which describes compaction and clearing events. It also keeps `tool_counts` (calls per tool name), `file_reads` (turn and path for each `read_file` call) and `hit_limit`, which is True if the session stopped because it hit the context window. The final messages, session notes and final text are stored too. For the trajectory, the example adds `input_tokens`, `cache_read_input_tokens` and `cache_creation_input_tokens` from the Claude API usage data, because `input_tokens` alone excludes cached tokens and would show dips that are only cache hits.